**Cancelling, archiving and reading dreams from Rust (beta)**

To cancel a dream from the Anthropic Rust SDK, the request is `POST /v1/dreams/{dream_id}/cancel`, sent by `cancel(DreamCancelParams)`. Archiving one goes to `POST /v1/dreams/{dream_id}/archive` through `archive(DreamArchiveParams)`. A new dream comes from `create(DreamCreateParams)` at `POST /v1/dreams`, and `retrieve(DreamRetrieveParams)` reads one back at `GET /v1/dreams/{dream_id}`. These four calls resolve to `BetaDream` when awaited. Enumerating dreams with `GET /v1/dreams` is the job of `list(DreamListParams)`, which resolves to `Page<BetaDream>`. Editing or deleting a dream has no matching method. All five calls sit on the beta accessor `client.beta().dreams()`.

```text
client.beta().dreams().cancel(DreamCancelParams)  -> BetaDream
client.beta().dreams().list(DreamListParams)      -> Page<BetaDream>
```